**Elicitation hook declines carry no visible explanation**

A Claude Code Elicitation hook can decline an MCP server's mid-task request for user input, but it cannot communicate why. Claude Code doesn't show the hook's stderr, and it doesn't show the hook's `reason` either. As a result, neither the user nor the MCP server sees the grounds for the decline.